Rosa's agent, which maintains the website of a regional bus operator, was just switched to Claude Fable 5.2. Its instructions and its harness, the code that runs the model's loop, were written for an earlier Claude model, and she is unsure what to keep.

The page "Prompting Claude Fable 5.2" advises on instructions and harnesses written for earlier models, for both Claude Fable 5.2 and Claude Mythos 5.2:

`https://platform.claude.com/docs/en/build-with-claude/prompt-engineering/prompting-claude-fable-5-2.md`

It also supplies prompt text and advice on effort, early stopping, approvals, code ownership, progress updates, subagents, built-up caution, and reports and refusals. Since the page sets out an order for applying all of this, Rosa does not have to decide which edit comes first. She follows that order while revising the bus agent's instructions, taking the page's prompt text where a topic matches her setup.